**An exact-name `allow` for a send tool**

An `allow` in `toolPolicy` that names a local Microsoft 365 connector send tool exactly, such as `outlook_send_mail`, takes effect in Claude Desktop 18.57950.1 or later. In the Claude tab, Claude calls the tool without asking. In Code, calls go by the user's permission mode and approvals, as for a tool with no `toolPolicy` entry. The `allow` counts only if it comes from device management (on Windows, machine policy under `HKLM`, not user policy under `HKCU`), from a bootstrap server that device management names, or from the Enterprise Admin Console.

```json
{
  "toolPolicy": {
    "outlook_send_mail": "allow"
  }
}
```